**Batch processing: async tool requests don't belong in it**

Batch processing has no support for async tools on Claude Platform. Two features mark a request as unfit for a batch: the wait tool, and a `status` field on a `tool_result` block. Such a request produces no 400 error when batched. It finishes with an `errored` result instead. The remedy is to send that request to the Messages API outside a batch.